A freelance marketer would like to test automating a few chores before committing to any hosted platform, and asks what the smallest starting setup is. Shahboz Ibragimov, a business development representative on Anthropic's Japan team, wrote in October 2026: "You don't need Managed Agents to start." He prototyped his whole fleet of agents in Claude first, with three pieces.

The first was a skill per agent, holding the instructions for one job. The second was a scheduled task for each skill, so that he didn't need to run it manually. The third was a shared folder on his laptop serving as the knowledge base, where every skill wrote its learnings: the difference between what it drafted and what he sent, plus anything new it dug up. He suggests starting in Claude and moving agents to Claude Managed Agents once there are more than a person can comfortably keep track of.